Kenji is a volunteer making his first contribution to an open-source Rust library. He has installed the Rust Analyzer LSP plugin, which links the official Rust language server to Claude Code, but he is unsure what to type to make use of it.

The plugin's listing suggests plain-language requests to Claude and gives four examples. For an overview of unfamiliar code, Kenji can ask "analyze this Rust code". Before changing a function, "find all references to this function" asks where it is used. When he meets an unknown data type, he can say "go to the definition of this struct". Ahead of submitting his patch, "check for clippy warnings in my project" asks for warnings from clippy, one of the two tools, with rustc, that supply the plugin's real-time diagnostics.